**We call Claude directly, through AWS and through Google Cloud. Do the version and beta headers for listing deployment runs change between them?**

They stay the same. For the beta List Deployment Runs endpoint (`GET /v1/deployment_runs`), which returns the records of Managed Agents deployment runs, Anthropic's example requests send this pair of headers on the Claude API, on Claude Platform on AWS, and on Google Cloud (Anthropic managed):

```bash
-H 'anthropic-version: 2026-10-21' \
-H 'anthropic-beta: managed-agents-2026-04-01'
```

`anthropic-version` carries the API version, `2026-10-21`, and `anthropic-beta` names the Managed Agents beta, `managed-agents-2026-04-01`. What does differ across the three platforms is the URL and the authentication: an API key on the Claude API, AWS SigV4 signing on AWS, and a Google access token on Google Cloud.